**Extracting only the summary text from Claude's reply**

To end up with a clean summary, both ends of the reply need trimming. The Claude Cookbook's August 2024 summarization guide has the prompt for `claude-sonnet-5-5` say "Wrap your entire summary in `<summary></summary>` tags." The front is cleaned in Python by splitting once on the opening tag, keeping the last part and stripping whitespace; `get_text` is the helper that pulls the text out of the Messages API response:

```python
return get_text(response).split("<summary>", 1)[-1].strip()
```

No split is needed at the back, because generation halts there and the closing tag is left out. The request parameter responsible is `stop_sequences=["</summary>"]`.